# Design note: why a Claude Desktop on 3P credential helper reads `CLAUDE_HELPER_CONTEXT`

A credential helper is an executable that prints a short-lived inference token to stdout. Claude Desktop on 3P runs it whenever a credential is needed for the configured inference provider, caches the output for a configurable time, and runs it again at expiry. The same script therefore starts in very different situations, some with a person at the keyboard and some without. Opening a browser or prompting for a device code suits only some of them.

To let the script tell them apart, Claude Desktop sets the environment variable `CLAUDE_HELPER_CONTEXT` on every invocation.

| Value | Situation |
| - | - |
| `interactive` | The user started a session and is present, so interactive sign-in is acceptable. |
| `mid-session-refresh` | A running session's credential expired. The user is waiting on a turn, so a silent refresh is preferred. |
| `scheduled-task` | A scheduled task began with nobody present. |
| `setup-test` | The in-app configuration window is testing the connection. |
| `background` | A background probe or health check is running. |

The resulting design rule has two branches. Under `interactive`, the helper may ask the user to sign in. Under any of the other four values, it should attempt its silent path, meaning a cached token or a refresh-token grant, and when that fails it should exit non-zero without blocking on input. Claude Desktop counts a non-zero exit as a refresh failure and displays the failure to the user.

One older signal remains for compatibility. During `setup-test`, the app also sets `CLAUDE_HELPER_MANUAL_RUN=1` for scripts that predate the context variable. Newly written scripts should make their decisions from `CLAUDE_HELPER_CONTEXT`.